A macro hedge fund trader suspects that the yen swap curve has moved to an unusual shape and wants a few summary numbers plus a list of trades that might follow from them.

In its last step, the `/analyze-swap-curve` command of the partner-built LSEG Financial Analytics Plugin (anthropics/financial-services GitHub repository) computes three curve metrics. The 2s10s slope compares the 2-year and 10-year points, the 5s30s slope compares the 5-year and 30-year points, and the 2s5s10s butterfly uses the 2-year, 5-year and 10-year points. The command then identifies opportunities of four kinds: steepener, flattener, butterfly or swap spread trades. It bases them on current levels versus historical norms, which is the comparison the trader's suspicion depends on. He can begin with:

```
/analyze-swap-curve JPY TONA
```